# Decision guide: where to launch Claude Code so the removal variable applies

`CLAUDE_CODE_EVEN_MORE_DANGEROUSLY_SKIP_PERMISSIONS=1`, available in Claude Code v2.1.311 or later, lets Bash `rm` and `rmdir` commands on critical paths, such as the working directory itself, run without a prompt in `bypassPermissions` mode. Decide first whether the environment is isolated and its contents expendable, since `rm -rf ~` can run unasked. If so, how the session is started determines whether the variable counts.

| How the session starts | Does the variable apply? | What to do |
| :- | :- | :- |
| Your own shell in a terminal, including an IDE's integrated terminal | It can | Read the startup line to confirm |
| VS Code extension's chat panel | No | Run `claude` in a terminal |
| Desktop app | No | Run `claude` in a terminal |
| A session's Bash tool or a hook | No, even with the variable on the command line | Run `claude` from your own shell |
| Background session | No, it starts without the variable | Run `claude` from your own shell |
| Agent team teammate in a split pane | No, it starts without the variable | Run `claude` from your own shell |
| Session created by a Remote Control server | No, it starts without the variable | Run `claude` from your own shell |

In every "No" row, critical-path removals keep their usual prompt or denial. The nested-session row is not a security boundary, so don't build protection on it.

When no startup line appears, don't conclude that the prompt is active. An Agent SDK app lacking the `stderr` option shows nothing, though removals can still go through unprompted. In other cases, verify the launch environment, the session's ability to enter `bypassPermissions` mode, and that `claude` isn't nested in another session.